A freight company's dispatch assistant calls Claude through Microsoft Foundry (hosted on Anthropic). Drivers asking for a depot address need an instant reply, while dispatchers rerouting five trucks need a worked-out plan. The team wants to know which models can decide the reasoning depth on their own.

That behavior is adaptive thinking, in which Claude chooses per request whether and how much to reason. Foundry hosted on Anthropic offers it through the Messages API on Claude Opus 5.6, 5.5, 5, 4.8, 4.7 and 4.6; Claude Sonnet 5.6, 5.5, 5 and 4.6; Claude Haiku 5.5; Claude Fable 5.2, 5.1 and 5; and Claude Mythos 5.2, 5.1 and 5. Claude Models on Google Cloud (Google managed) supports exactly the same models.

On a model where adaptive thinking is off by default, the team sets `thinking` to `{"type": "adaptive"}`. No token budget is needed.